**New to MCP here. If I turned a server off, does listing my servers in Claude Code still connect to it?**

No. Claude Code 2.1.238 (August 20, 2026) changed `claude mcp list` and `claude mcp get` so that a disabled MCP (Model Context Protocol) server is displayed as `⊘ Disabled`. Before that release, the two commands connected to disabled servers to run a health check.

```bash
claude mcp list
```

When a row in the output reads `⊘ Disabled`, it tells you the server is switched off. It says nothing about whether the server would respond, because Claude Code made no connection to test it.